**Q: How many tools does Taplio expose to Claude, and what's in there besides drafting and media?**

Taplio's listing on the Claude marketplace shows 19 tools in total for its LinkedIn plugin. Eight deal with drafts, such as `create_draft` and `publish_draft`, and five deal with media, such as `upload_media` and `pick_media`. The remaining six are:

- `get_analytics_overview`
- `get_post_analytics`
- `get_post`
- `list_posts`
- `get_me`
- `search_inspiration`

Two of those six carry "analytics" in their names. Taplio says Claude reads analytics back as plain answers rather than a dashboard, and that inspiration comes from its database of 5M+ viral posts.